**Runbook review: no-gap changes for our Docker Compose MCP tunnel**

The runbook under review updates a Claude Enterprise MCP tunnel by running a second Compose project next to the first. Four points need work.

**Preconditions are missing.** State that the tunnel must be below its tunnel client limit, that `docker-compose.yaml` may define only `setup`, `mcp-proxy` and `tunnel-client`, and that it may hold no `name`, `networks`, `ports`, `container_name` or named volume. Also require that the MCP servers stay off the first project's Docker network, because the new project gets a separate one. Failing any of these means deploying with a gap.

**The proxy should start alone.** Record both names, start only `mcp-proxy`, and require `mcp-proxy listening` before moving on:

```bash
OLD=$(docker compose config | sed -n 's/^name: //p'); NEW=mcp-tunnel-$(date +%s)
docker compose -p "$NEW" up -d mcp-proxy && sleep 5 && docker compose -p "$NEW" logs mcp-proxy
```

**The failure path forgets the files.** After a failed check, the edit must be undone or corrected at once, since the first project reads the identical files upon restart.

**Cleanup leaves `.env` untouched.** Use the full final command, which removes the old project and stores the new name in `COMPOSE_PROJECT_NAME`:

```bash
docker compose -p "${OLD:?}" stop tunnel-client && docker compose -p "${OLD:?}" down &&
  sed -i."${NEW:?}" '/^COMPOSE_PROJECT_NAME=/d' .env && rm ".env.$NEW" &&
  printf '\nCOMPOSE_PROJECT_NAME=%s\n' "$NEW" >> .env && unset OLD NEW
```

Confirm with `docker compose ps`, which should list the new project's containers.